A request for a comprehensive investigation, such as the following, gets a structured document in return:

```
/analyze Prepare a data quality assessment of our customer table -- completeness, consistency, and any issues we should address.
```

It contains an executive summary of key takeaways, an explanation of approach and data sources under methodology, and detailed findings backed by evidence. Caveats, limitations and data quality notes are included, as are recommendations with suggested next steps. This is the formal report format that Anthropic's Data Analyst plugin defines in `/analyze`.